**Human pauses and the 5-minute cache**

People reply on their own schedule, and a pause can outlast the 5 minutes that a cached prefix survives by default on the Claude API. A miss bills the whole prefix at the cache-write price rather than the read price. For a Claude conversation where someone waits between turns, start by counting how long the gaps between requests are and how often long ones occur. That count is the basis for picking the prompt cache duration.